**Q: After moving to a new Mac, one of my Code sessions didn't show up in Claude Desktop. It was a normal local repo. How do I bring it over?**

Code sessions need their folders copied and trusted before an import. In Claude Desktop on third-party (3P), copy the session's folder to the new device and trust it, then import the same export file again and click **Import as my own**.

Claude Desktop 5.1231.0 and later list the folders that you still need to copy and trust on the import's last screen, under **Folders with Code sessions not imported yet**. These steps don't apply to a session that ran on an SSH host or in Windows Subsystem for Linux (WSL), because those sessions don't move.